`claude-sonnet-5-5 end_turn` is the output of a manual refusal retry on the Claude API when the first model declines and the second answers. The Python SDK loop sends one request to `claude-haiku-5-5` and, after a refusal, to `claude-sonnet-5-5`. When the loop finishes, this line runs:

```python
print(response.model, response.stop_reason)
```

The first printed word is the model that answered, and the second is its stop reason, `end_turn`, where a declined request would show `refusal`.